**Open `tool_use` blocks in a stream**

An open `tool_use` block is what remains when a streamed strict tool call ends unfinished after you have received part of it. In the Claude API, a strict tool is one with `strict: true`, which enforces its JSON Schema on inputs. The open block has three marks: it never gets a `content_block_stop` event, its input is cut short, and no other block comes after it.